**Narrowing a TRES balance report to one status**

To see only one kind of result from a TRES Finance versus DeBank comparison, such as the Major discrepancies (delta over 10%), a reader opens the HTML report and clicks a status button. The choices are All, Match, Minor, Major, Missing, Untracked and Position. The PDF rendering offers no such buttons, because this filter bar is an HTML-only feature of the report from the TRES Finance plugin's tres-asset-balance-validation skill for Claude Code.